Kwame, a home cook on Claude Free, lets his chats be used to improve Claude and doesn't mind that for most of them. One long chat is different: in it he refined a hot sauce recipe that he'd like to keep out of future training. He doesn't want to change his overall choice because of a single conversation.

Deleting that chat is the fitting move. On Claude's consumer plans (Free, Pro and Max), a chat that is deleted from the chat history will not be used to train future models. Kwame can leave Model Improvement, the Privacy Settings option that allows training on his data, switched on and remove only that conversation.

Deletion has a limit here. The chat's data will still be included in model training runs that are already in progress, and in models that have already been trained.